**Sandbox-per-session images and memory stores**

Sandbox-per-session is the self-hosted Claude Managed Agents (beta) pattern in which every session runs in its own throwaway container built around the SDK's `EnvironmentWorker`. If sessions attach memory stores, the image must let the worker write to `/mnt/memory`. Bind-mounting the memory directories to the host is unnecessary, as the worker uploads changes before the sandbox exits and nothing is left to clean up once the sandbox is discarded. One caution applies to early shutdown: use a signal that the entrypoint converts into cancellation, because a kill prevents that upload from running.